Whether a payroll run is staged in Gusto or shipped as a run sheet depends on Gusto's blockers, so Claude checks them first with `list_payroll_blockers` and explains them in plain English. An error on that call means Gusto is not delivering data. So does an empty result from either of the next two pulls, `list_employees` and `list_pay_schedules`, when the company reports a headcount. In those cases Claude halts the Gusto path, states that it has, and the run sheet is the outcome. The procedure belongs to the payroll-prep skill in Anthropic's Small Business plugin.